`client.skills.create(...)` and `client.beta.agents.create(...)` sit at different paths in the Anthropic Python SDK. The first creates a custom skill, a package of expertise you wrote. The second creates the Claude Managed Agents (beta) agent that uses it, taking `name`, `model`, `system`, and a `skills` list in which `anthropic` and `custom` entries can appear together.

```python
import anthropic

client = anthropic.Anthropic()

agent = client.beta.agents.create(
    name="Financial Analyst",
    model="claude-opus-5-6",
    system="You are a financial analysis agent.",
    skills=[
        {"type": "anthropic", "skill_id": "xlsx"},
        {
            "type": "custom",
            "skill_id": "skill_01AbCdEfGhIjKlMnOpQrStUv",
            "version": "latest",
        },
    ],
)
```